**The `amount` field in `POST /v1/organizations/spend_limits`**

In the Claude Enterprise Admin API, `amount` is the new per-user limit for the period. It is given in minor units as a non-negative integer decimal string, such as `"75000"`. Two values have special meaning: `"0"` disables usage credits for the member, and `null` removes the limit so the member is unlimited. A value that is negative, fractional, or not a valid decimal string returns 400. The API is in public beta and available to Enterprise organizations with usage credits enabled.